**How to add an entry to claude-code-playground**

claude-code-playground (anthropics/claude-code-playground on GitHub) is where Anthropic's DevRel team shares Claude Code setups, skills and demos. Its `CLAUDE.md`, the file of working instructions that Claude follows in the repository, sets out how a new entry gets in. The README notes that outside contributions are not accepted yet, and that issues and pull requests from outside Anthropic may be closed without review.

1. **Begin with the template.** Every new entry starts from `_template/README.md`. It must also satisfy every item in `_template/PREFLIGHT.md`.

2. **Give the entry its own folder.** The folder goes under the matching directory, which you find in the directory map in `README.md`. One of the directories listed in that map is `claude-code/hooks/`.

3. **Put everything the entry needs inside that folder.** Entries are self-contained, so dependencies, lockfiles, scripts and instructions all live in the entry's folder. Dependencies, package manifests and tooling must not be added at the repository root.

4. **Scan before you commit.** Run the private repository's pre-flight scan first, and fix anything that it reports.

5. **Open a pull request.** This is the way an entry is added, and a maintainer reviews the pull request before it merges.

One prohibition goes with the last step. `CLAUDE.md` says: "Never add a workflow, hook, script or scheduled task that publishes entries automatically." A script that belongs to a demo can sit in that demo's folder, but a script whose job is to publish entries on its own is ruled out.